**Anatomy of a Pydantic response envelope for Claude**

An envelope is the outer JSON object of an API response. When Claude has to produce one, the Claude API's structured outputs feature applies: the request includes a JSON schema, and the response follows it. Users of the Anthropic Python SDK write the schema as Pydantic classes and pass the outermost class as `output_format` to `client.messages.parse`, with a supported model such as `claude-opus-5-6`.

```python
from pydantic import BaseModel


class Payload(BaseModel):
    message: str


class APIError(BaseModel):
    code: str
    detail: str


class Metadata(BaseModel):
    request_id: str


class APIResponse(BaseModel):
    status: str
    data: Payload
    errors: list[APIError] | None = None
    metadata: Metadata
```

The top-level class has four fields, which show three ways of typing a value.

| Field | Declared type | Kind of value |
|---|---|---|
| `status` | `str` | A plain string |
| `data` | `Payload` | A nested object with `message` |
| `errors` | a list of `APIError`, or `None` | An optional list, default `None` |
| `metadata` | `Metadata` | A nested object with `request_id` |

Nesting works by naming one `BaseModel` class as the type of a field in another. `Payload` and `Metadata` each appear as a single object, while `APIError` appears as the element type of a list, with every element holding a `code` and a `detail`.

Only `errors` is given a default. Its declaration, `errors: list[APIError] | None = None`, lets the same class describe a body that reports errors and a body that has none to report.